Alerting, anomaly detection, baselining, and correlation across sessions for Claude Code activity all have to be built in an organization's own tools. The place for them is an observability backend or a SIEM, short for Security Information and Event Management platform. The reason is the scope of what Claude Code provides for auditing: it emits just the raw stream of OpenTelemetry events.